**The `default` value inside `human_review`**

`default` appears in the `human_review` field of an `org_workspace_policy_updated` activity when that field's `type` is `optional`. These activities come from `GET /v1/compliance/activities` in Anthropic's Compliance API. The value is `"disabled"`, `"enabled"` or `"unspecified"`, and it is the Workspace Policy's default human review setting. It neither restricts nor changes any Workspace.

```json
"human_review": {
  "type": "optional",
  "default": "unspecified"
}
```